Sentence stems and a vocabulary glossary belong on every tier's math worksheet by default, so the At and Above groups receive them just as the Below group does (rubric O5). Two further choices are also made without comment: the lesson is split into below / at / above tiers, and the whole lesson is differentiated, exit ticket included. These three silent defaults come from rule R8, Scope and defaults, in the math reference file that the `k12-lesson-differentiation` skill in anthropics/k12-teacher-skills loads for math lessons.